An internal admin dashboard at a logistics company needs one screen showing every collection of plugins in its Claude Enterprise organization, both company-run and personal, newest first. The developer had been asking team leads to fill in a spreadsheet.

These collections are called plugin marketplaces, and the Plugins API lists them with `GET /v1/organizations/plugin_marketplaces`. The response covers the organization's marketplaces and members' personal marketplaces, sorted by `created_at` descending, so the newest-first order needs no extra work. For separate tabs, filter by `owner_type`, which takes `organization` or `user`. A `source` filter is also available; a marketplace's source is `manual`, `github`, `gitlab`, or `public_git`. The `limit` parameter accepts 1 to 1,000.

The call needs an Enterprise Admin API key with the `read:plugins` scope. The Plugins API serves Claude Enterprise organizations only, not Claude Console organizations or those with HIPAA readiness enabled.